Why did this tool call stop for approval? In Claude Managed Agents there are two possible answers. Either the tool is configured so that approval is requested under the `always_ask` policy, or the `auto` policy looked at the call and reached no determination. The tool-use event carries the same marker for both, so a client on the beta sessions API handles them with one check. That marker is the evaluated permission `ask`, read in PHP as `$event->evaluatedPermission === 'ask'`.